A computational chemist runs three projects at once. He wants Claude to know in all of them that he likes terse explanations with code first, but each project has its own datasets, parameters and deadlines that he wants recorded precisely. He assumes he must pick a single method for carrying context between chats.

He can use two together. Claude's memory, the notes Claude takes and brings into later chats when the feature is on, can cover how he likes to work. A folder of files that Claude can open can hold the details of each project. Each half keeps its own maintenance: he should read the memory now and then in Settings, since Claude chooses what enters it, and he has to keep the project files current.